`connectWithReconnect()` is the sample function that the Zoom plugin's `setup-zoom-websockets` skill offers for automatic reconnection, which the skill recommends for reliable Zoom WebSocket event streams. It calls `connectWebSocket()`, the skill's function that gets an access token and opens the connection to Zoom. It then listens for the `close` event and, when that fires, schedules itself to run again after 5 seconds.

```javascript
function connectWithReconnect() {
  const ws = connectWebSocket();
  
  ws.on('close', () => {
    console.log('Connection lost. Reconnecting in 5 seconds...');
    setTimeout(connectWithReconnect, 5000);
  });
  
  return ws;
}
```